**Endpoint types on Claude Models on Google Cloud (Google managed)**

Claude Models on Google Cloud (Google managed) has three endpoint types: global, multi-region and regional. They differ in where requests are sent. With an Anthropic SDK, the region value passed at client creation selects the type. With cURL, the endpoint type determines the host and the `locations` segment of the URL. This Python client uses the global type:

```python
from anthropic import AnthropicVertex

client = AnthropicVertex(project_id="MY_PROJECT_ID", region="global")
```